Connected apps and Claude features inside a Claude artifact do not function for every person who opens a shared link. On Team and Enterprise plans, an artifact that uses connected apps or asks Claude questions can be shared by link when External sharing permits it. Those capabilities, however, don't work for anyone opening the link from outside the organization, nor for anyone who opens it without signing in.